Coverage for the API credits that come with Claude Max, Ultra, and Team plans is confined to the Claude Platform. Four products draw on them: the Claude API, Claude Managed Agents, the Claude Agent SDK, and the playground in the Claude Console. Claude Code isn't covered, and neither is extra usage in the Claude apps. Cloud platforms are excluded too, and using the Claude Console together with a cloud platform doesn't make the credits available there.